**If I give `/apollo:prospect` something loose like "good sales leads", it'll just guess and run the search, won't it?**

It isn't meant to. The Apollo plugin's prospect skill tells Claude to ask 1-2 clarifying questions before proceeding when the ICP, your ideal customer profile, is vague. The skill also sets a floor on what it needs: a title or role, together with either an industry or a company size. "Good sales leads" supplies none of these. A description like "heads of marketing at e-commerce companies in Europe" clears the minimum, because it gives a role and an industry.